Timelines and waiting periods might be absent from plans that Claude Opus 5.6 produces, for example a plan for a rollout. The API adds a note about the model's approximate writing speed to the system prompt, and the model's rough time estimates for a task it is given usually assume that it does the work. A developer who needs a timeline should ask for one and say who will carry out the work:

```text
Include a timeline for this rollout. Our operations team will do the work.
```